**"Contact your admin to request access to this feature."**

This message is what a Claude Enterprise member sees on a feature that their custom roles don't grant. Custom roles are roles the organization defines to control which features members can use, and they govern members whose role is set to "Custom." The feature, Cowork for example, appears greyed out alongside the message. Admins look for it when testing the restricted state after setting up role-based permissions.